**Q: We're expanding into a new jurisdiction. If I update that inside regulatory-legal's customize skill, it only touches that one plugin, yes?**

No, it reaches further. In Anthropic's claude-for-legal repository, company name, industry, jurisdictions, practice setting and stage are shared across all 12 plugins through a single file:

```
~/.claude/plugins/config/claude-for-legal/company-profile.md
```

When you change one of those fields with `/regulatory-legal:customize`, the skill instructs Claude to write it to that shared file and to tell you about the wider effect:

> This change affects all 12 plugins — any plugin that reads your jurisdiction footprint now sees [new value].

Your new jurisdiction will therefore be visible to any claude-for-legal plugin that reads the jurisdiction footprint.